**Getting ready for a sales call in about 10 minutes**

A sales rep with a customer meeting coming up needs to know the state of the deal and the right things to ask once the call starts. Claude Cowork can write both into a single prep sheet. Claude Academy teaches this as a Sales workflow of roughly 10 minutes, and the use case is named "Call prep."